**Our automation uses the Agent SDK and GitHub Actions, and some engineers run Claude Code on Bedrock. Do we need to plan for Claude calling EndConversation there?**

No, the tool isn't available in those setups. EndConversation, which ends the current Claude Code session, is absent from non-interactive `-p` runs, sessions through the Agent SDK's TypeScript and Python packages, GitHub Actions, and cloud sessions. In the CLI it needs an interactive terminal session.

Provider also rules it out. It is not available on Amazon Bedrock, Claude Platform on AWS, Google Cloud's Agent Platform, or Microsoft Foundry, or on sessions signed in through a cloud gateway. Your engineers on Bedrock therefore won't have it even in an interactive terminal.